**Architecture decision record: three prototypes on one Claude Ultra credit balance**

**Status:** Accepted.

**Situation.** One developer with a Claude Ultra plan runs three prototypes: a summarizer that calls the Claude API, an agent built with the Claude Agent SDK, and an experiment on Claude Managed Agents. The plan includes monthly API credits, which are delivered to a linked Claude Console organization. All three products are covered, as is the Console playground. Claude Code and extra usage in the Claude apps are not, so they fall outside this budget.

**Problem.** The agent experiment is unpredictable and could use up credits that the summarizer needs.

**Option A: a separate Console organization per prototype.** Rejected. A Claude plan links to exactly one organization, and an organization receives credits from only one plan. Two of the three organizations would get nothing from this plan. Rotating the link is impractical too, since the subscriber can't change it and must contact support.

**Option B: one organization with no separation.** Rejected. All covered usage in the linked organization draws from the same balance, so nothing would cap the experiment.

**Option C: one organization, with a workspace per prototype.** Chosen. Giving a project its own workspace and setting that workspace's spend limit caps what the project can spend.

**Consequences.**
- The plan is linked to the organization where all three prototypes are built.
- The experiment's workspace gets the tightest spend limit.
- If credits are purchased later, the included credits are spent before the purchased ones.